An integration on Amazon Bedrock that needs Claude Sonnet 4.6 has to get two details right: the ID format and the endpoint. The ID follows Bedrock's own style, `global.anthropic.claude-sonnet-4-6`, instead of the Claude API's `claude-sonnet-4-6`. The APIs that reach the model are InvokeModel and Converse, and the endpoint that holds both of them is named `bedrock-runtime`.